Farah teaches high school biology and has one free afternoon. She would like Claude to follow her lab-handout format every time, but she fears that setting this up will turn into a project lasting weeks.

Anthropic's "Complete Guide to Building Skills for Claude" gives a much shorter estimate. A skill is a set of instructions, packaged as a simple folder, that teaches Claude how to handle a specific task or workflow. The guide says that by its end, readers will be able to build a functional skill in a single sitting. It tells readers to expect about 15-30 minutes to build and test a first working skill using the skill-creator. That figure covers both building and testing, applies to a first skill, and assumes the skill-creator is used. Farah can plan to read the guide and then set aside that amount of time.